While testing his change to anthropic-sdk-typescript, Emeka inspects an outgoing request and finds two faults. Entries that the caller had put in one HTTP header have vanished, and a different header appears twice. His code handled the two headers the wrong way round.

The repository's CLAUDE.md has a separate rule for each kind. A header that holds a list is appended to and de-duplicated, and it is not overwritten. Existing entries stay, new ones are added, and repeats are removed. A header that holds one value is replaced and not appended to, so that it is never sent twice.

Emeka fixes his code by first deciding which kind each header is. For the list header he adds his entry and removes duplicates. For the single-value header he swaps the old value for the new one.